# Timeline: three SWE-bench Pro run dates in 2026 and what each showed

Anthropic ran Claude models on an internal 482-problem subset of SWE-bench Pro, a public software engineering benchmark, on several dates. Effort, mentioned below, is the setting that exchanges cost for intelligence.

## August 26: Claude Fable 5.1

One run took place at the model's default effort. Counted over the 478 problems described next, Claude Fable 5.1 solved 92.3% at $1.19 USD per solved task.

## September 19 to 20: Claude Opus 5.5

These runs used a benchmark version whose grading containers could reach internal package mirrors and nothing else. That version dropped a problem whose test needs a live website, and the reference solution failed on three others. The remaining 478 became the basis for Claude Opus 5.5 and Claude Sonnet 5.5 figures and for the Claude Fable 5.1 and Claude Sonnet 5 figures placed next to them.

Results were expressed relative to `high` effort. At `medium`, its default, Claude Opus 5.5 lost about 2.5 points and cost about 70% as much per task. At `low`, it lost about 8 points and cost about a third as much.

## September 24: Claude Sonnet 5.5 with an advisor

A small check tested how often Claude Sonnet 5.5 asked a Claude Opus 5.5 advisor for help through the advisor tool. It covered 20 of the 478 problems, one attempt each, in four configurations. The prompt was the advisor tool documentation's suggested system prompt for coding tasks.

| Effort | Without the prompt | With the prompt |
| --- | --- | --- |
| `high` (default) | 0 of 20 | 0 of 20 |
| `xhigh` | 3 of 20 | 4 of 20 |

Every consult at `xhigh` came on the attempts that had the most turns.